**Q: We're seeing a 403 from Zoom saying "This user is not allowed to access this resource." Our app already has `meeting:write`, so scopes can't be the cause, can they?**

They can. That message comes with Zoom error code `3001` and HTTP 403, and the Zoom plugin's common-errors reference in Anthropic's `knowledge-work-plugins` repository treats it as a missing permission. It advises three things: verify that the user has an appropriate role (Admin or Owner), check whether the Zoom REST API endpoint requires admin-level scopes, and use an account-level scope. Its example of the last step is using `meeting:write:admin` instead of `meeting:write`, so holding `meeting:write` may not be enough.